**`match` and `target` in the Create Federation Rule response**

`match` and `target` are nested objects in the response of the Claude API's Create Federation Rule endpoint (`POST /v1/organizations/federation_rules`). `match` lists the conditions that a verified JWT must satisfy, in the fields `audience`, `claims`, `condition` and `subject_prefix`. `target` describes what the rule targets, in `service_account_id`, `type` and `service_account_name`. The excerpt shows their shape, mostly with placeholder values:

```json
"match": {
  "audience": "audience",
  "claims": {
    "foo": "string"
  },
  "condition": "condition",
  "subject_prefix": "subject_prefix"
},
"target": {
  "service_account_id": "svac_01SDCCSbTxrXDpWc1phhtcfK",
  "type": "service_account",
  "service_account_name": "service_account_name"
}
```